A stretch of requests can end up without Transcripts if one setting was off when they were sent. Enabling it afterward isn't a dependable repair, because those requests might still have none. The setting is the Compliance API, and the warning covers workspaces that use the beta Enterprise Frontier Safeguards on Claude Models on Google Cloud (Anthropic managed). Confirm its state before sending anything and leave it on. You'll find it as the **Compliance API** toggle in the Claude Console, under platform.claude.com/data-controls/compliance.